**`ModelInfo` identity fields (TypeScript Agent SDK)**

`ModelInfo` describes an available model in the TypeScript Agent SDK. Its `value` is the model identifier you pass in API calls. `displayName` is a human-readable name, and `description` covers the model's capabilities. The optional `resolvedModel` gives the model ID that `value` resolves to; for the `haiku` alias entry, that is `claude-haiku-5-5`. This field requires Claude Code v2.1.197 or later.

```typescript
// identity fields of ModelInfo
value: string;
resolvedModel?: string;
displayName: string;
description: string;
```